Marta runs a small pottery studio and has built a class-booking app with help from Claude Code. It works on her laptop, but customers cannot reach it. She needs somewhere to run the app, a place to keep bookings, room for photos of finished pieces, and a way to send booking confirmations. She would rather not sign up with four separate providers.

CMO Studio, a plugin listed in the Claude marketplace, is aimed at this problem. Its listing describes it as a way to put apps online from Claude Code, Cursor or any AI agent. According to that listing, it brings four things together in one place: hosting, Postgres databases, file storage and transactional email, meaning automatic messages such as confirmations. Those four items match Marta's four needs. To get the plugin, she opens https://claude.com/marketplace/plugins/cmo-studio and selects "Add to Claude", which opens in a new tab.